"Cloud sessions" is the label that replaced "Web" on the admin Claude Code setting, as listed for Claude Code on the web in the 2.1.277 changelog; the redundant read-only Mobile row beneath it was removed. The same changelog entry covers Claude Tag, where the Pylon credential preset in access bundles was changed so admins can point it at Pylon's EU host.